A volunteer who maintains a community garden's website wonders whether Claude could answer planting questions from members. Before designing anything, she wants to send one question and see one answer come back, and she doesn't know how many steps stand in the way.

The Claude Platform quickstart has three stages. First, she signs up for a Claude Console account at https://platform.claude.com/, or signs in to one she already has. Second, she authenticates in one of two ways: by signing in with the `ant` CLI, the command-line tool for the Claude API, or by creating an API key. Third, she makes a single request. That request can go out through cURL, through the `ant` CLI, or from a short program that uses an Anthropic SDK. When it completes, she has sent Claude a question and received its answer.